An engineer on a payroll-assistant product built an alert that predicts repeat attempts from the status code alone: a 5xx from the Claude API means another try is coming. One day a server error shows up and no second attempt follows.

The place to look is the response headers. The Anthropic Java SDK normally retries connection errors, timeouts, 408, 409, 429 and 5xx responses. When a response includes an `x-should-retry` header with `true` or `false`, the SDK follows that value instead of the HTTP status. A 5xx with `false` is not retried, and `true` leads to a retry whatever the status would have suggested.

To confirm, the engineer can catch `AnthropicServiceException`, the class that each error-response exception extends, and read `e.headers().values("x-should-retry")`, which returns the header's values as a list.